`async_tools = { enabled = {} }` on `anthropic_beta_deployment` in the Anthropic Terraform provider lets an agent keep working while its tool calls run, but the API refuses it if a model that the agent can use doesn't support async tools. The provider's `anthropic_models` data source reports which models have that support, through this attribute on each item:

```hcl
capabilities.async_tools.supported
```